**A widget notice that lingers after adding credits**

Adding usage credits doesn't always clear a Claude-made widget's limit notice right away, and the wait can last 30 minutes or longer. The notice arises when a widget that asks Claude runs beyond the plan's limit without credits. On custom home screen widgets in Claude for Android, in beta for Pro, Max, and Ultra subscribers, its wording is "Usage limit reached."